# Troubleshooting: Claude Code updates and Windows administration

**Symptom: our Windows managed settings file sits under ProgramData.**
Managed settings are the settings an administrator deploys for Claude Code. Version 2.1.2 (January 9, 2026) deprecated one Windows location for them, and administrators should migrate to the other:

```text
Deprecated:  C:\ProgramData\ClaudeCode\managed-settings.json
Migrate to:  C:\Program Files\ClaudeCode\managed-settings.json
```

**Symptom: Claude Code was installed with winget, and nobody knows how to update it.**
Support for Windows Package Manager (winget) installations was added in 2.1.2. That support included automatic detection of the winget installation and update instructions for it. Run `claude --version` to see whether the installed copy predates 2.1.2.

**Symptom: plugins are not updating on a machine where the main auto-updater is disabled.**
Use the `FORCE_AUTOUPDATE_PLUGINS` environment variable, also from 2.1.2. It was introduced to allow plugin autoupdate even when the main auto-updater is off, so the two no longer had to share one on-or-off state.

**Symptom: I need to switch release channels and cannot find the option.**
A release channel is the stream of releases that an installation follows. Open `/config`, where version 2.1.3 (January 9, 2026) added a toggle between the two channels, `stable` and `latest`. Versions 2.1.2 and 2.1.3 carry the same release date, so check the version number and not only the date: the toggle belongs to 2.1.3, while the winget, plugin and managed settings changes belong to 2.1.2.